**Target dates at 7, 30, 90 and 180 days after close**

Four target dates structure the post-closing workplan, all measured from the date the deal closed. Close plus 7 days is the target for the phase labeled `day_1`. Close plus 30 days belongs to `day_30`, close plus 90 days to `day_90`, and close plus 180 days to `day_180`. A workplan item names its phase with one of those labels:

```yaml
phase: "[day_1 / day_30 / day_90 / day_180]"
```

This schedule is built into the tracker of `integration-management`, a skill in the corporate-legal plugin of Anthropic's claude-for-legal repository.